Serving more clients with the same students and professor, while giving students more hours for the analysis and strategy that make clinical education worthwhile, is what Anthropic's README says its law clinic plugin achieves. The method is to cut the time spent on tasks surrounding the lawyering. Claude for Law School Clinics sums this up as a design principle under which it "accelerates the non-educational parts" and "preserves the analytical work."